Priya leads a six-person team that builds a booking app. More and more of their pull requests contain code an AI wrote, and she wants several people to sign off on those before they merge, without slowing down changes her colleagues wrote by hand.

Agent Approval Check does this. It is a GitHub Action in the anthropics/claude-code-action repository, in the `agent-approval-check` directory. It requires N human approvals on any pull request containing commits authored by an AI agent, which can mean Claude, Claude Code, or any bot identity she configures. Pull requests without agent activity are unaffected, so hand-written changes get no extra requirement from it. Priya chooses N with the `required_approvals` input, which defaults to `2`. According to its README, this is the same gate Anthropic runs internally on every agent-authored PR.